The `org:admin` scope belongs on the access token behind every Admin API request that sets up customer-owned storage on Amazon S3, a feature of Anthropic's Enterprise Frontier Safeguards (EFS) beta that keeps a workspace's Sealed Safety Data in your own bucket. The scope alone is not sufficient, because the account that owns the token must also hold the admin role. Anthropic's examples take the token from the `ANTHROPIC_AUTH_TOKEN` environment variable, and with cURL it travels in this header:

```
authorization: Bearer $ANTHROPIC_AUTH_TOKEN
```